**Code that reads correctly but looks wrong**

A freelance developer building a booking page for a yoga studio has been burned before: the styling seemed right in the editor, yet the finished page had cramped spacing and a button hidden behind a photo. He wonders whether an AI collaborator will catch that kind of problem before handing work over.

The frontend-design skill in Anthropic's claude-plugins-official repository instructs Claude to critique its own work while it builds, not only at the end. Where the environment supports it, Claude is told to take screenshots and review them. The skill gives its reason in a phrase: "a picture is worth 1000 tokens."

The screenshot step depends on the setup. If the developer's environment cannot capture images, the instruction to self-critique still stands, but without pictures to inspect.